**Q: Can Parallel Search compare two websites for me, or does it just return links?**

It does more than return links. With the Parallel Search plugin added to Claude, you can search the web, read specific pages and compare sources side by side. The plugin's Claude marketplace listing suggests three uses in particular: company research, image search, and a web research report with citations. Access differs among those. Fast image search works without a Parallel account, subject to usage limits, but advanced image search and Research both need you to sign in, and tool availability varies by account and client.